A backend developer tries to get Claude Code onto a fresh machine and sees a line beginning `Failed to fetch version from downloads.claude.ai`. He searches that opening phrase, finds conflicting advice, and starts reinstalling things at random.

The useful part is the tail of the message, where the reason is given. Reading it splits the problem in two.

If the reason is about certificates, for example `unable to verify the first certificate`, he should treat it as a TLS or SSL connection problem. A corporate proxy that inspects TLS traffic is one cause of that error, and the fix there is to make the download trust the proxy's CA certificate.

If the reason is anything else, certificates are the wrong place to look. He should check network connectivity to `downloads.claude.ai` instead.